A freelance developer is building a tool for a property management firm that posts maintenance updates to Zoom chat. His first attempt to send a message doesn't work, although the address and the request body look right and the user can access the channel. He wonders whether the app has the right permission.

The Zoom plugin, a partner-built Claude plugin in the anthropics/knowledge-work-plugins GitHub repository, covers this case in its team-chat skill. Among the common pitfalls of sending a message through the Zoom Team Chat API, the skill lists wrong scopes, a scope being a named permission. It says to use the correct scopes and names this one:

```
chat_message:write
```

So the developer checks that his integration uses `chat_message:write` when it calls `POST https://api.zoom.us/v2/chat/users/me/messages`. For choosing the auth model, scopes and redirect flow of a Zoom app, the plugin also offers the `/setup-zoom-oauth` workflow.